The founder of a twelve-person online shop is choosing between an assistant that tailors marketing copy to each customer and one that organizes the team's scattered internal notes. The 2026 State of AI Agents Report on claude.com shows how respondents rated such tasks. After data analysis and report generation (60%) and internal process automation (48%), the agentic tasks named most impactful were managing and summarizing internal knowledge bases (41%), complex customer query resolution (35%), competitor and market monitoring (30%) and personalized content creation (25%).

Personalized content looks weak overall, but company size matters. Among startups and small and medium businesses (SMBs), 32% called it one of the most impactful tasks, against 23% of enterprises. Knowledge base management still scored higher in her size group, at 43%.